# How to Mark State Divergences in `bar-prep-questions`

The `bar-prep-questions` skill in the Law Student plugin of Anthropic's claude-for-legal repository drills students on bar questions. A divergence is a point where the student's state rule differs from the majority or Uniform Bar Exam (UBE) rule, and Claude is given these steps for marking one.

**1. Look at the rule being tested, and ignore the subject heading.** Contracts shows why. California departs from the general rule on its statute of frauds carve-outs and on CA-specific consumer contract rules. It does not depart on UCC § 2-207 or on consideration under Restatement § 71.

**2. If the rule has no material divergence, say so inside that question:**

```
[CA does not diverge on UCC § 2-207 — this answer holds on the CA bar.]
```

**3. If the answers differ, write the split out in the set format:**

```markdown
**Correct: C**

**Why C (UBE/majority rule):** [rule + application]

**Your jurisdiction (CA) diverges:** Under [California Evidence Code § X / CRPC Rule Y / CA Penal Code § Z], the rule is [jurisdiction-specific rule]. Under that rule, the answer would be [A/B/C/D].
```

An "On the bar exam" note follows this block, and a one-line "Rule to remember" that flags the split closes the explanation.

**4. Never stamp one subject-level tag on every question.** A student who sees "[CA does not materially diverge on this subject]" throughout Contracts stops reading it, and the repeated tag hides the divergences that matter.

**5. Skip the tag when the question is California-specific by construction.** A CA Community Property question on a state-specific essay day already makes its framing explicit.